"Erase what you have on me, but keep my plant-care reminders coming," writes a subscriber to a gardening-advice app built on the Claude API. The developer's first idea is to remove the subscriber's record and make a fresh one afterward.

On Claude Platform that record is a user profile, identified by a `uprof_` ID that the customer's requests carry. For an end customer who stays after an erasure request, the delete comes last:

1. Create a new user profile.
2. Switch the customer's requests to the new ID.
3. Delete the old user profile with `DELETE /v1/user_profiles/{id}`, which can't be undone.

Two checks come before these steps. If the app offers this customer zero data retention (ZDR), the developer first reads Anthropic's rules for replacing a user profile. If the old profile is attached to a workspace, the rules for that case apply before switching IDs or deleting.